**My Claude API org webhook endpoint shows `"state": "disabled"` but `disabled_reason` is blank. Shouldn't a disabled endpoint always have a reason? Looks like a bug to me.**

That's expected behavior. `disabled_reason` explains why Anthropic disabled an organization webhook endpoint automatically, and it's filled in for that case. It is an empty string in two other situations: when the endpoint is enabled, and when your organization disabled the endpoint itself.

A `state` of `"disabled"` with an empty `disabled_reason` therefore points to your own organization having disabled the endpoint. Organization webhook endpoints are a beta feature that uses the `anthropic-beta: webhooks-2026-10-07` header. Anthropic turns them on for each organization, and organizations with HIPAA readiness enabled can't use them.